# Support reply: Google Cloud calls still fail after a Compose restart

**Question.** We run self-hosted Claude Managed Agents with Docker Compose and want model calls to go to Claude Models on Google Cloud (Google managed). We added the block below to the settings file, put `GOOGLE_APPLICATION_CREDENTIALS` in `.env`, and restarted. It doesn't work yet.

```yaml
inference:
  provider: vertex
  project_id: my-project
```

**Reply.** Work through these four points in order.

1. **Add the region.** Under `vertex`, `region` is mandatory. Use `global`, or pick a location of Google Cloud's Agent Platform that offers your models, for instance `region: us-east5`. Confirm also that `my-project` is the project you want, since calls run in it and are charged to it.
2. **Pass the file as well as the variable.** `GOOGLE_APPLICATION_CREDENTIALS` only names a credentials file. On Compose, each variable and each file that forms the cloud credential has to be passed to the server.
3. **Replace the restart.** A restart rereads neither `.env` nor `docker-compose.yml`. You edited `.env`, so run this instead:

   ```bash
   docker compose up -d
   ```

4. **Check the Google Cloud side.** The server authenticates with Google Application Default Credentials, and the identity in your file needs `roles/aiplatform.user` on the project. The project itself needs the `aiplatform.googleapis.com` API turned on, along with the Claude models your agents name.

After the servers are up again, finish the procedure by checking the provider.